**Is there a cap on how many values a tag key's list can hold? Our import script for Claude project tags added values fine for a while, then started failing with a `400`.**

There is a limit on active values, and you can confirm that you reached it by reading `error.details.error_code` in the response. The Admin API for project tags (beta, header `ce-project-tags-2026-10-09`) returns `too_many_listed_tag_values` with status `400` when the tag key's list is at that limit.

To make room, an owner can archive values in claude.ai. Because the limit counts active values, ask an owner to archive the ones you no longer use, and then run the import for the remaining values.